**`fallbacks` in beta Message Batch requests**

`fallbacks` is an optional, opt-in field in a request's `params` on the Claude API beta endpoint `POST /v1/messages/batches`. It makes the server retry on one or more substitute models when the requested model declines for policy reasons, trying them in order. The string `"default"` asks for the requested model's server-defined default fallback configuration:

```json
{"fallbacks": "default"}
```

Some models don't support fallbacks. On those, a list of fallback models returns a 400 error, whereas `"default"` runs the request on the requested model alone and a declined request stays declined.